**Getting formulas to hold values before Excel opens the file**

A spreadsheet formula has no value until Excel opens the workbook if the recalculation engine cannot evaluate it, and LibreOffice covers fewer functions than Excel. For a workflow that recalculates with LibreOffice, the safer choice is the older function set. This is why the xlsx skill in Anthropic's anthropics/skills repository directs Claude toward Excel-2007-era functions, naming `SUMIFS`, `INDEX`, `MATCH`, `IFERROR` and `SUMPRODUCT`. None of these five requires a prefix when written into a file.